**I've blocked out time to re-upload certificates in the Claude Console whenever we renew our tunnel cert by hand. That's part of the process, right?**

You can free up that time. What you registered in the Console is the CA certificate, and a server certificate renewal doesn't change it. For an MCP tunnel on Claude Platform (research preview) deployed with Docker Compose and without programmatic access, renewal means signing a new server certificate with the CA you already have (`data/ca.crt` and `data/ca.key`) and replacing `data/tls.crt` with the result.

Anthropic verifies the tunnel's inner TLS handshake against the registered CA, and the new certificate comes from that same CA. The proxy polls its certificate file and reloads it, so no restart is required either.